A translation agency's deploy script creates a fresh container setup for its agent on every release. To avoid duplicates, the developer keeps a spreadsheet of the setups that already exist, and it has drifted out of date.

The Claude Managed Agents API can answer that question directly. These setups are environments, reusable configuration templates for containers, and one collection path handles both jobs the script has:

```
GET  /v1/environments    list environments
POST /v1/environments    create an environment
```

The script can call `GET` first, look for the environment it wants, and send `POST` only when none is there.

The list is paginated through the `limit` and `page` parameters. A script that reads one response and stops may miss environments on later pages and create a duplicate anyway, so it should work through the pages before deciding that something is missing.